**About 30 percent more tokens for the same text**

Budgets and `max_tokens` settings that were sized for Claude Haiku 4.5, Claude Sonnet 4, Claude Sonnet 4.5 or Claude Sonnet 4.6 need a second look before Messages API traffic moves to Claude Sonnet 5.6. Identical text counts as roughly 30 percent more tokens there, with variation by content, so a given token figure covers less text. The source of the increase is Claude Sonnet 5.6's tokenizer, which differs from the one in those four models.